**What does an MCP tool call look like when it reaches an Inference hooks server?**

*I want a realistic payload before writing rules.*

With Inference hooks (Claude Enterprise only), it arrives at your AI security server as a `tool_use` block inside a tool call frame:

```json
{
  "type": "tool_use",
  "id": "toolu_01GhIjKlMnOpQrStUvWxYzAb",
  "tool_name": "crm_search",
  "input": {
    "query": "accounts renewing in Q4"
  },
  "tool_info": {
    "type": "third_party",
    "toolset_name": "crm",
    "origin": "https://mcp.crm.example.com",
    "verified_origin": true
  }
}
```

The tool's name is in `tool_name` and the model's arguments are in `input`. The `tool_info` object describes the provider: here a third-party server in the `crm` toolset, at `https://mcp.crm.example.com`. Because `verified_origin` is `true`, Anthropic connects to that server itself.